The Python warning in the Claude Security plugin's `/claude-security` menu appears when `python3` 3.9 or later isn't on your `PATH`. To fix it, install Python 3, or put a newer `python3` first on your `PATH`, and then start a new Claude Code session. You can check the version that your shell finds with this command:

```
python3 --version
```

The result must be 3.9 or later for the plugin.